`reconciliation` and `assetBalance` are two TRES Finance GraphQL queries described by the tres-recon-gaps skill of the TRES Finance plugin. According to the skill, `reconciliation` takes an `endDate` parameter and returns `gap` with basic balance fields. `assetBalance` returns `historicalBalance`, `reconciliation` (the same value as `gap`) and `fiatValue { value, unitPrice }`, and it is preferred for enriched data. Should the `gap` field time out on large datasets, the skill says to use `assetBalance.reconciliation`, which it calls more reliable.